HTTPS requests from the Anthropic Java SDK travel through a proxy declared with the HTTP type, despite what the name suggests. Passing `new Proxy(Proxy.Type.HTTP, new InetSocketAddress("proxy.example.com", 8080))` to `proxy()` on `AnthropicOkHttpClient.builder()` therefore covers HTTPS traffic as well. That object only describes where the proxy is, by hostname and port. If the proxy also demands a password, the same builder needs one more call, and that call is `proxyAuthenticator()`.